A program that embeds the `srt-win` CLI of the Anthropic Sandbox Runtime (srt) into its own multicall binary needs srt to spawn that binary instead of the packaged `vendor/srt-win/<arch>/srt-win.exe`. Once the path is configured, each spawn carries `--srt-win` in `argv[1]`, which lets the embedding program's dispatcher hand control to `srt_win::run_from_args`. Without a configured path, the packaged executable is the one resolved. The Windows-only key for this is `windows.srtWin.path`.